A recruiter at a mid-sized logistics company already uses Juicebox to look for people to hire, and she already spends much of her day working in Claude. She would like to stop jumping between the two whenever she wants to start a search or check on candidates.

The Claude marketplace on claude.com lists a plugin for this, named Juicebox. Its listing describes it in one line: "Launch sourcing agents and get candidate and usage insights from Juicebox in Claude." Sourcing here means finding candidates for a role, and a sourcing agent is a Juicebox agent put to work on that search. With the plugin, she can launch those agents and get insights on candidates and usage while staying inside Claude. To set it up, she opens the Juicebox page at claude.com/marketplace/plugins/juicebox and selects "Add to Claude", which opens in a new tab.